**Post-incident review (illustrative): new sandbox pods ran no sessions after file copying was enabled**

*System:* self-hosted Claude Managed Agents on Kubernetes, with the Files API, which is in preview.

**Background.** File copying moves attached files into a session's sandbox and moves the agent's outputs out. Kubernetes sandboxes get it from an extra container in every sandbox pod, whose image is `cma-filesync`. That container raises the pod's limits by 0.5 CPU and 128 MiB of memory.

**What went right.** Working in the top directory of the running release's archive, the operator reused the `$REGISTRY`, `$TAG` and `$PLATFORM` values from the other image builds:

```bash
docker buildx build --platform "$PLATFORM" -f kubernetes/filesync/Dockerfile -t "$REGISTRY/cma-filesync:$TAG" --push .
```

The operator then set `sandbox.files.enabled` to `true` in the sandbox values file and upgraded the chart:

```bash
helm upgrade cma kubernetes/chart --namespace cma -f cma-values.yaml --wait
```

**What went wrong.** The team's custom sandbox image came from an earlier build. Before copying is turned on, all sandbox images, custom ones too, have to be built with the scripts and `ant` version in the release's archive. New pods that use an earlier image can't run any session.

**Actions.**

1. Rebuild the custom image with the archive's scripts and `ant` version.
2. Add a `cma-filesync` build from the new archive to every upgrade, since sandbox pods can't start when that image is missing.
3. Repeat the values change and `helm upgrade` for each environment, substituting its release name, namespace, values files and `--set` options.
4. Confirm that `sandbox.workspace.size` holds a session's attached files, outputs and working directory combined.
5. Test with a new session, because one that already has a sandbox doesn't gain copying.